A tax-preparation assistant lets accountants pay for their own Claude usage. One firm is leaving, and the developer has to stop charging it from server code, without touching more than necessary.

Linked billing in Claude Platform OAuth offers two back-end routes for this. Claude Platform OAuth is a Beta Service: it can change and might not be suitable for production use. A connection is the record that ties the customer's Claude organization to their user profile in your organization.

- A revocation request to `auth.claude.com` ends one connection or every connection of your app on the profile.
- The Claude API's unlink endpoint, `POST /v1/user_profiles/{id}/unlink` on `api.anthropic.com`, always ends every connection of your app on the profile.

If the developer wants to end exactly one connection, only the revocation request, sent with the stored `connection_id`, can do it.